A gardening advice bot written in Go gets a successful reply from the Claude API, but its developer expected a single string to print. What came back is a list of items, and he is unsure how to pull out the words.

In the Anthropic Go SDK, `response.Content` holds content blocks, the pieces that make up a message. The way to read text is to loop over them, call `block.AsAny()` on each, and type-switch on the result. Given a `response` returned by `client.Messages.New`:

```go
for _, block := range response.Content {
    switch variant := block.AsAny().(type) {
    case anthropic.TextBlock:
        fmt.Println(variant.Text)
    }
}
```

Inside the `anthropic.TextBlock` case, `variant` has that concrete type, and its `Text` field holds the text. Blocks of any other type match no case and are skipped, so the bot prints only the written advice.